Reading hub data and changing hub hosts in Zoom Events call for differently spelled scope names. Listing hubs, hub hosts or hub videos falls under a plural name: `zoom_events_hubs:read` or `zoom_events_hubs:read:admin`. Creating a new hub host or removing one falls under a singular name with no "s": `zoom_events_hub:write` or `zoom_events_hub:write:admin`. These are classic OAuth scopes, spelled as shown in `classic-scopes.md` in the Zoom plugin of the anthropics/knowledge-work-plugins repository.